GMO Pepabo's MuuMuu Domain plugin handles domains that a user already owns, in addition to new purchases. Through conversation with an AI, the user can review owned domains together with their expiration dates and check the details of each one. The plugin also lets the user view and update nameservers and turn auto-renewal on or off.